**`user_profile_id` type check**

`user_profile_id`, an optional field in leaves (event entries) of the beta Access Transparency transparency log on the Claude Compliance API, is copied unchanged whenever the Activity Feed serves a string for it. The empty string qualifies. A number, boolean, array, or object in that position means the verifier must reject the event. This Python fragment applies the rule to a parsed `event` and the `leaf` dictionary under construction:

```python
value = event.get("user_profile_id")
if isinstance(value, str):
    leaf["user_profile_id"] = value   # "" is kept
elif value is not None:
    raise ValueError("reject event")
```